The onboarding reference of hiring-screener, a skill in Anthropic's Small Business plugin, claims that a bad first day is the most common cause of a hire not sticking and that it is entirely preventable. It says the failure is almost always the same: the hire's access does not work and nobody knows what they should be doing. It therefore calls for a specific, timed day-one schedule, with this example:

```
7:00  Ray - welcome, paperwork, walk the shop
8:00  Marcus - truck, tools, inventory
9:00  Ride along with Marcus, 3 service calls
3:00  Ray - questions, what week 1 looks like
```